Values from the Get effective organization settings endpoint of Anthropic's Compliance API are resolved values, and they can differ from the configuration an administrator last saved. The endpoint applies four inputs before it responds:

- Regulatory restrictions, such as HIPAA
- Feature-availability rules
- Defaults for the organization's type
- Dependencies between features

The result describes what is enforced for the one linked organization named in the request, where a linked organization is one that sits under your parent organization.